**Q: What can I actually do in the MCP Inspector once it's connected to my server?**

Four things. You can list the tools the MCP server offers, call any of them with inputs you choose, read exactly what the server sends back, and view the server's log. With a room booking server, for example, you could confirm that `find_available_rooms` and `book_room` both appear, call `find_available_rooms` for six people at 10 a.m., and read the response just as Claude would receive it. The log helps most when a call fails, since an error message doesn't always state the cause.